Claude Platform on AWS, the Anthropic-operated way to use Claude through an AWS account, still supports SigV4 request signing for teams arriving from Amazon Bedrock. Much around the signature differs, though. Depending on the Bedrock integration you leave (`bedrock-mantle` or `bedrock-runtime`), the move changes the signing context, base URL, API format, model IDs, SDK client and package, streaming format, request headers and region availability.